**Sign out everywhere in Claude for Government**

**Sign out everywhere** is an action in the **…** menu on each user's card on the Claude for Government **Users** page. It ends every session the user has open, both in the browser and in Claude apps across all of their devices. It does not block the account: the user can sign in again unless their account is deactivated.